**Fetching organization information from TypeScript**

Organization information is read with a GET request to /v1/organizations/me. That path has no placeholder to fill, unlike a path such as /v1/models/{model_id}, and the matching SDK call has no arguments at all. The result is typed `OrganizationInfo`, and in Anthropic's TypeScript SDK the method that produces it is `retrieve` on `client.organization`.

```ts
// GET /v1/organizations/me
client.organization.retrieve()
```